**I'm new to this. If I hook Datarails FinanceOS up to Claude, what data does Claude actually see, and do I need to write queries?**

You ask your questions in plain language. The Datarails FinanceOS connector links Claude to your company's consolidated financial data, which the Claude marketplace listing spells out as actuals, budgets, forecasts and business metrics. According to that listing, the answers you get back are "grounded in your live finance tables." A question about a budget or a forecast, for example, can be typed as an ordinary sentence, and the listing's claim is that the reply draws on the company's finance tables in Datarails.